**MCP connector data retention and mid-conversation servers**

The MCP connector, which lets a Claude Messages API request use the tools of servers listed in `mcp_servers`, has its own data retention terms, and requests that use the connector keep those terms. This covers the beta case in which a server is added partway through a conversation by appending a system message with a `tool_addition` block that defines an `mcp_toolset`. Such a request uses the connector, so the connector's terms apply to it.